A wedding planner likes the idea of making little tools with Claude but freezes at a blank chat box. She is unsure what is possible, would prefer to adapt something that already works, and tends to lose track of what she has made.

The artifacts space in the Claude app, introduced by Anthropic on June 25, 2025, covers each of these. Artifacts are the apps, tools and games Claude creates from a described idea, and the space offers four things. She can browse curated artifacts for inspiration. She can customize existing creations, which Anthropic says takes minutes. When she has an idea of her own, she can build from scratch through simple conversation. Finally, she can organize everything in one place. She reaches the space from the app's sidebar.